# Advice column: is a three-wildcard deny enough on Claude Platform on AWS?

**The letter.** "Our interns use Claude Platform on AWS under a broad IAM role. I added denies on `aws-external-anthropic:Create*`, `Delete*` and `Archive*`. Can they still alter a session?"

**The reply.** They can if the role allows `UpdateSession`, a name that none of your wildcards match. That action authorizes `POST /v1/sessions/{id}`, sending events through `POST /v1/sessions/{id}/events`, and the resource routes `POST /v1/sessions/{id}/resources`, `POST /v1/sessions/{id}/resources/{id}` and `DELETE /v1/sessions/{id}/resources/{id}`. Its sixth route, `POST /v1/sessions/{id}/threads/{id}/archive`, archives a thread. Your interns can thus send events, add or delete resources and archive threads.

To shut every write route under `/v1/sessions`, deny these four:

```text
aws-external-anthropic:CreateSession
aws-external-anthropic:UpdateSession
aws-external-anthropic:ArchiveSession
aws-external-anthropic:DeleteSession
```

One path remains outside that list. `ProcessEnvironmentWork`, the action meant for self-hosted environment workers, lets its holder stop a session that runs in a self-hosted environment. Check whether the interns' role includes it.

The `Delete*` deny deserves a second look on its own, since it misses three operations that remove or retire something. Deleting a skill version is `UpdateSkill`, deleting a session resource is `UpdateSession`, and archiving an agent is `ArchiveAgent`. Your `Archive*` rule happens to catch the agent case, but skill version deletion stays possible until `UpdateSkill` is denied.